**How much should my app's Claude API credential be able to reach when it drives Managed Agents?**

One workspace. For Claude Managed Agents (beta), Anthropic's first choice is to authenticate the application through a Workload Identity Federation rule that is enabled in a single workspace only. Where you can't use federation, fall back to an API key scoped to one workspace.

There is a platform caveat. If you access Claude through Claude Models on Google Cloud (Anthropic managed), don't assume workspaces draw the access boundary you expect. Read how access through Google Cloud IAM works before you depend on workspaces to limit who can reach what.